**Creating and deleting webhook endpoints for Breezy from Claude**

Two tools deal with webhook endpoints when Claude is connected to Breezy Hire. As the names indicate, `create_webhook_endpoint` creates an endpoint and `delete_webhook_endpoint` deletes one. Both come with Breezy HR MCP, the plugin on the Claude marketplace for managing a hiring workflow in Breezy, from job creation to reporting on hiring activity.